**First step of the RAG build in the "Building with the Claude API" course: how do I split the document?**

Load the file, then pass its text to `chunk_by_section`, a helper function from this Claude Academy course that divides a document into logical sections. In Python:

```python
with open("./report.md", "r") as f:
    text = f.read()

chunks = chunk_by_section(text)
chunks[2]  # Test to see the table of contents
```

Here report.md is the course's fictional sample report, sitting in the same folder as the code. The last line is a quick check: looking at `chunks[2]` should show the report's table of contents. These chunks, the manageable pieces of the document, are what the next step of the retrieval-augmented generation (RAG) pipeline turns into embeddings.